Claude Code gained the ability to draw charts in the terminal, according to an entry in Anthropic's changelog dated November 20, 2026. The entry is filed under the CLI surface, meaning the command-line interface, and it credits the feature to easel, which it describes as a new built-in mod. Its headline reads "Claude Code can now draw charts in the terminal."